A Claude Code mod is a plugin whose code registers event handlers, called hooks. Claude Code runs a hook when its event happens, such as when Claude calls a tool or when the spinner is drawn. A small mod has three files:

```text
first-mod/.claude-plugin/plugin.json
first-mod/hooks/hooks.json
first-mod/hooks/register.js
```

`plugin.json` is the plugin's manifest. `hooks.json` points to your code file. `register.js` holds your code; it's called the hooks module, and it tells Claude Code which events to run your functions on.